Priya is a freelance web designer with a messy week of paperwork ahead. A prospective client wants a quote, a retainer client should be billed on the same schedule every month, and she has a software bill and a client's check to enter.

The Intuit QuickBooks Plugin for Claude covers this transaction work. For invoices and estimates, it can create, update, send, duplicate and schedule them, so the quote goes out as an estimate and an earlier invoice can be duplicated as a starting point. It can set up recurring invoices, which suits the retainer. On the recording side, it handles bills, expenses, payments, deposits, transfers and journal entries, which takes care of the software bill and the check.